**Switching `config.type` from `cloud` to `self_hosted` is a one-line change. Is there a catch on the security side?**

The catch is that several jobs become yours. On a self-hosted environment for Claude Managed Agents, tools execute in your own container, so you own:

- Container hardening, such as running non-root, using a read-only root filesystem and dropping capabilities.
- Egress restriction for the sandbox. There is no default limit.
- Custody and rotation of `ANTHROPIC_ENVIRONMENT_KEY`, the credential for the environment's work queue.
- Least privilege for the process that executes tools.
- Retention and redaction of logs.

One further item applies when the agent runs untrusted code: create one workspace and one environment for each trust boundary.